A request that enables both web search and web fetch on the Claude Messages API starts with citations on for one tool and off for the other. Web search always has them enabled. Web fetch treats them as optional and leaves them disabled until the tool definition says otherwise. To let Claude cite specific passages from the pages it fetches, add `"citations": {"enabled": true}` to the web fetch entry, an option that the Claude Managed Agents version of the tool doesn't have.